**The `org_directory_resync_*` compliance activities**

`org_directory_resync_started`, `org_directory_resync_completed` and `org_directory_resync_failed` track organization directory resyncs in the Compliance API activity feed (`GET /v1/compliance/activities`).

- `org_directory_resync_started`: the resync was started asynchronously.
- `org_directory_resync_completed`: the resync completed successfully.
- `org_directory_resync_failed`: the resync failed.

Every one of the three carries `resync_uuid`, a string holding the UUID that identifies the directory resync run. Unlike `id` and `created_at`, this field is not marked optional.